**I use Claude through Google Cloud (the Anthropic managed option). What URL and credentials create a memory store for my agents?**

Your project and workspace ID go into the URL, and the bearer token comes from `gcloud` application-default credentials:

```bash
curl https://claude.googleapis.com/v1/projects/$ANTHROPIC_GOOGLE_CLOUD_PROJECT/locations/global/workspaces/$ANTHROPIC_GOOGLE_CLOUD_WORKSPACE_ID/invoke/v1/memory_stores \
    -H 'Content-Type: application/json' \
    -H 'anthropic-version: 2026-10-21' \
    -H 'anthropic-beta: agent-memory-2026-07-22' \
    -H "Authorization: Bearer $(gcloud auth application-default print-access-token)" \
    -d '{
          "name": "x"
        }'
```

Note that the location segment is `global` and that the usual `/v1/memory_stores` path follows `/invoke`. Creating a memory store is a beta operation, so `anthropic-beta` must carry `agent-memory-2026-07-22` or `managed-agents-2026-04-01`. The body needs only `name`.